A bash call is chosen on Anthropic's side, executed on one of your machines, and its result is returned for the model to use. File tool calls follow the same loop. The program handling the execution step is the worker, which you run yourself and which is also able to serve custom tools. Claude does not move to your hardware in this design, which Claude Managed Agents (beta) names a self-hosted sandbox.